Attrition predictions and the retention of key team members are two of the four topics that one Claude marketplace integration says it covers; the other two are work performance and employee satisfaction. That claim comes from the listing for Visier, an integration that works on a user's people and work data in Visier and is available only with a Vee subscription.